A ferry operator has just withdrawn next month's timetable, yet agents in its travel-notice writer are still producing text from the old one. The work is a workflow run: a background script from dynamic workflows (in beta) on self-hosted Claude Managed Agents.

Ending it takes two steps. First, list the open runs to get the session ID and run ID. On Kubernetes:

```bash
kubectl -n cma-server exec deployment/cma-server -- /usr/local/bin/cma-server sched -config /etc/cma-server/config.yaml runs
```

Use the earlier object names if the server values file sets `earlierNames: true`. Then repeat the command, replacing `runs` with `end-run <session-id> <run-id>` for one run or `end-run <session-id> --all` for all of that session's runs.

An ended run can't be resumed, and the session's agent can still start another.